`g_idle_add()` is the function that the Zoom plugin's video-sdk/linux skill (partner-built, in `anthropics/knowledge-work-plugins`) says to use for scheduling a call on the GLib main thread. It matters because, by the skill's account, every call to the Zoom Video SDK for Linux must be made on the main thread. An SDK call issued from a background thread returns error 2, named Internal_Error. The skill links this rule to its `examples/command-channel.md` page.